**`managed-mcp.json` added during a Claude Code session**

`managed-mcp.json` is a file that an administrator can add for Claude Code, and adding it while a session is running can make MCP (Model Context Protocol) servers stop loading. Claude Code 2.1.326 (November 16, 2026) added a message that explains the reason when this happens. The same release changed a file added mid-session so it may apply at the next check, and open sessions need a restart for it to apply in full.